**Glean connector: what it is**

Glean is a connector listed in the Claude marketplace. Its stated purpose is to bring enterprise context to Claude and to other AI tools. It does this through Glean's Remote MCP server, which is the piece that Claude and other MCP-enabled applications connect to. The listing's tagline reads "Bring enterprise context to Claude and your AI tools", and the page carries an "Add to Claude" link.